An environment can be archived or deleted, and the two calls differ. Archiving is a POST to /v1/environments/{environment_id}/archive and gives back the `BetaEnvironment`. Deleting is a DELETE on /v1/environments/{environment_id} and gives back `BetaEnvironmentDeleteResponse`. That item path also serves reads (GET) and updates (POST), while /v1/environments serves creation (POST) and listing (GET). All six operations are beta methods of the Anthropic Python SDK on `client.beta.environments`.

```python
client.beta.environments.archive(environment_id) -> BetaEnvironment
client.beta.environments.delete(environment_id) -> BetaEnvironmentDeleteResponse
client.beta.environments.retrieve(environment_id) -> BetaEnvironment
client.beta.environments.update(environment_id, **params) -> BetaEnvironment
client.beta.environments.create(**params) -> BetaEnvironment
client.beta.environments.list(**params) -> SyncPageCursor[BetaEnvironment]
```